**How much can Claude Opus 5.5 read and write, and does it handle pictures?**

*I'm new to this. I want to send Claude Opus 5.5 a pile of text plus some screenshots and get back a report with a generated illustration. What are the limits?*

Claude Opus 5.5 has a context window of 1M tokens, which is about 555k words on the current tokenizer. Its maximum output is 128K tokens on the synchronous Messages API.

Screenshots are fine, since Claude Opus 5.5 accepts both text and images as input. Its output, however, is text, so it can write the report but won't return an image. For reports longer than 128K tokens, the Message Batches API allows up to 300k output tokens with the `output-300k-2026-03-24` beta header.